**Design note: budgeting a nightly ticket-summary job on the Claude API**

*Context.* Our team wants to summarize the day's support tickets overnight. Every request repeats the same long instructions, and nobody needs the results until morning.

*Cost levers.* Two Claude API features fit this workload. The Batch API is meant for tasks that are not time-sensitive and carries a discount. Prompt caching lowers the cost of context that repeats across requests. We don't have to choose between them: the two discounts stack, and using them together saves significantly compared with standard API calls. The design therefore uses both.

For the estimate, we take the cache read price from the model we pick, because it varies. Cache hits list at $0.20 per million tokens on Claude Opus 5.6 and $0.10 on Claude Sonnet 5.6.

*Constraint.* The job should not be built as Claude Managed Agents sessions if we want the batch discount. Those sessions are stateful and interactive, have no batch mode, and so get only the caching side of the savings.

*Funding the prototype.* The Claude API offers no free tier, so even the prototype needs credits. We subscribe to the Claude Team plan, which, like Max and Ultra, includes monthly API credits that we can claim. If we need more, we will buy them on the Claude Console Billing page (`platform.claude.com/spending/billing`), where the minimum purchase is $5 USD.

*Open items.* Any question about how the combined pricing applies to our job goes to support@anthropic.com.